One contract is worth checking before planning a Claude deployment on Google Cloud's Agent Platform that stores encrypted copies of prompts and responses in the project's Cloud Storage buckets. When the company and Anthropic have a Business Associate Agreement (BAA), the organization cannot get that capability on this platform at present. The unavailability applies to the organization, not to selected requests. The beta feature affected is Enterprise Frontier Safeguards (EFS).